On Monday afternoon, Sofia cleaned up what she thought was an unused test setup in Claude Console. On Wednesday her team at an online bookstore told her that she had removed the organization they actually work in. Her first idea was to rebuild everything by hand.

There is a better route, and it has a deadline. Anthropic's Support team can restore the account data of a deleted Claude Console organization within seven days of deletion. To get it restored, Sofia contacts Support and asks for the deletion to be reverted. Two days have passed, so she is inside the window and should write now.

After seven days the deletion cannot be reversed. For that reason, a Console Admin should confirm which specific organization is to be deleted, and back up any necessary data, before clicking "Delete this organization."